Potentially malicious software that traditional security tools might miss is what Claude helps Stairwell identify, by analyzing programs and files collected from customer systems. According to Anthropic's case study, Claude's role is to improve how the Stairwell platform processes and explains security threats. Core malware detection itself is the job of Stairwell's own proprietary system, which is called Maleval.